**Where does the claude-api skill's eval report get the one-line description of a variant, and where do I explain my reasoning for an edit?**

`change.md` covers both. Every non-baseline variant directory (`v1`, `v2`, ...) should contain one, saying what changed and why. Its first non-heading line becomes the variant's one-line description, so make that line a summary:

```markdown
# v3
Shortened the tool descriptions.

The long versions repeated instructions from the system prompt.
```

Here the description is "Shortened the tool descriptions." If `change.md` is missing, the report's Harness Changes panel, which covers edits to the files under test, has no rationale. A reader then sees that a metric moved but not what caused it.